**Q: What is the jdtls-lsp plugin on the Claude marketplace?**

The slug `jdtls-lsp` belongs to a plugin named Java LSP (Eclipse JDT.LS). LSP here refers to a language server, a background program that analyzes code in one language and answers questions about it. The plugin integrates the Eclipse JDT Language Server, abbreviated JDT.LS, with Claude Code, so that Claude Code gets code intelligence for Java and broader Java development support. Its marketplace listing sums it up as "Java language server (Eclipse JDT.LS) for code intelligence". In practice that support covers things such as error detection, code navigation and refactoring in Java projects.